Whether an organization must ask for access before sending `speed: "fast"` requests to a Claude model depends on the model and the usage tier. Some models need no access request on qualifying tiers, because they already have a default fast mode rate limit. Release status matters too: on Claude Opus 5, the feature is in research preview. The feature in both cases is fast mode on the Claude API.